A ticketing company runs its concert business on AWS and a recently acquired sports division on Google Cloud. Both teams want a seating-chart agent whose work staff can follow live, and the lead developer needs to know whether one design can serve both and how mature it is.

The session event stream of Claude Managed Agents covers both teams. It carries a session's events to the application in real time, and it is offered on four platforms: the Claude API, Amazon Bedrock, Claude Platform on AWS, and Claude Models on Google Cloud (Anthropic managed). Its status is beta on every one of the four, so neither division gets a non-beta version by choosing a different cloud. The beta header that the feature uses is `managed-agents-2026-04-01`.